A handler for the `session.status_idled` webhook is the first of two ways to catch paused tool calls (`evaluated_permission: ask`) in scheduled Claude Managed Agents sessions, which run from deployments (beta) and which nobody streams. The user registers the handler's URL in Console. The handler lists the session's events and answers each paused call with `user.tool_confirmation`, denying unless the user gave a rule. With async tools enabled, the webhook might not come, so a timer also lists the events of `running` sessions and answers each call once.